# Claude and other models in Chatbase's side-by-side comparison

Chatbase, an AI customer support platform, built a comparison tool that let its customers test different AI models side by side. Anthropic's case study on Chatbase says the tool revealed Claude's superior conversational abilities. The case study does not identify the Claude version or the other models involved, and the contrasts below are founder Yasser Elsaid's own characterization.

| Aspect | Claude, according to Elsaid | Other models, according to Elsaid |
|---|---|---|
| Style | "more conversational" | "less warm, just straight to the point" |
| Content of replies | "provides more details" | Not separately described |
| Engagement with the person | "asks questions at the end, trying to see if the problem was solved" | "not really conversing with the person" |

## What the case study says followed

Once Chatbase customers had implemented Claude, they consistently stayed with it, according to the case study. It credits Claude's natural tone and its understanding of context with making the model effective for customer support without extensive customization. The case study also reports that Chatbase's user adoption tripled since the integration.

## Customization remains available

Extensive customization was not required, in the case study's account, but companies on Chatbase can still adjust the personality and tone of their AI agent. Elsaid gave one illustration of how far this goes: "A few people use their AI agent as their brand mascot to communicate with customers."